**The universal controller pattern in the Zoom plugin's Windows skill**

The universal pattern described by the partner-built Zoom plugin's Windows Meeting SDK skill has three steps, and the skill says it works for all features. First, get the feature's controller, a singleton, from the meeting service. Second, implement the controller's event listener (observer pattern) with every required method. Third, register that listener through `SetEvent()` and call the controller's methods.

```cpp
IMeetingAudioController* audioCtrl = meetingService->GetMeetingAudioController();
// MyAudioListener implements IMeetingAudioCtrlEvent
audioCtrl->SetEvent(new MyAudioListener());
audioCtrl->MuteAudio(userId, true);
```